The fullscreen button for an MCP App (an interactive interface inside a Claude conversation) comes from the app itself: the developer provides it. Once in full screen mode, a close button appears in the native header bar. There's one addition on web and desktop. Where the side panel is available, Claude also displays its own expand button above an inline app that supports `fullscreen`. The side panel isn't available in every organization or conversation.